**Design note: who does what when an MCP tunnel install is decommissioned**

Removing one cluster or host from a Claude Enterprise MCP tunnel divides work between the operator, who runs commands, and an Owner, who revokes credentials. The goal is narrow: one install of the tunnel stack goes away while the tunnel and its connectors remain. If no other install would be left, the correct action is to remove the tunnel.

The operator starts by finding which installs share the certificate authority (CA), moves the CA if added hosts are staying, tests a remaining install, and stops the departing one. Revoking tokens follows, then revoking an unused CA, and deleting credentials closes the sequence.

**Tokens.** The Owner looks up tokens by name on the tunnel's page and revokes the install's own connect token along with any setup token it received. A shared connect token is the exception. When another install uses the same one, it is kept until the final step is done and then replaced on that other install.

**CAs.** The operator's fingerprint record decides what the Owner may revoke under **Certificates**. For an added Docker Compose host, the record lists each fingerprint of the first host whose certificate it uses. For an install in the middle of a CA replacement, it lists the old fingerprint from earlier records and any new one printed. A CA still served after a return to the old CA, or by an install that prints nothing, goes in as well.

CAs recorded for remaining installs or added hosts stay, as do new CAs they have yet to adopt. Revoking one in use breaks requests at once, until an Owner re-adds it or it is replaced.